Femi, a keen grants writer at a community health nonprofit, has built a Claude skill for drafting reports and wants all his colleagues to have it. His executive director likes the idea but wants someone responsible to look at each skill before it reaches every employee.

Claude organizations have a setting for this. Under Organization settings > Plugins & skills, an Owner checks that Publishing is set to Requires review. With that value, an Owner approves a skill before everyone in the organization gets it. Femi's skill would then reach staff only after that approval.

Anthropic's nonprofit guidance lists this check among the few settings that enforce an AI use policy on Team and Enterprise plans. Someone with the Admin role can't change it and needs to pair up with an Owner.